Intuit Accountant Suite and Intuit QuickBooks are two separate Claude connectors. What sets Intuit Accountant Suite apart is that it is built for accountants. Its listing says that new features made explicitly for accountants will be rolled out across the beta. The listing directs anyone running a small business to use the Intuit QuickBooks connector instead.